The `advisor` value `{"type": "disabled"}` removes the advisor, the model that the primary thread consults mid-turn, from a Claude Managed Agents (beta) agent that already has the `multiagent_20261001` type. Update the agent with `multiagent` set to:

```json
{"type": "multiagent_20261001", "advisor": {"type": "disabled"}}
```

The removal has to be explicit. An update that leaves `advisor` out keeps the existing advisor in place.